**My integration test asserts that all threads are idle the moment the budget is reached, and it's flaky. Bad test or platform bug?**

The test assumes something that Claude Managed Agents (beta) doesn't guarantee. A multiagent session has a single budget shared across its threads, but the threads pause independently as that cap is reached. One of them can already be paused while another is finishing its in-flight request.

Each pause is reported on the session stream as `session.thread_status_idle` with `stop_reason: budget_reached`, plus the thread's `session_thread_id` and `agent_name`. Rewrite the assertion to track those events thread by thread. The first `budget_reached` shows that one thread has paused, and it says nothing about whether the others have stopped yet.